**I assumed the Claude Agent SDK starts from a blank slate and ignores my CLAUDE.md unless I opt in. But my agent is clearly following it, and I never set `settingSources`. Is that a bug?**

That is the intended default. In the Claude Agent SDK, omitting `settingSources` (`setting_sources` in Python) has the same effect as passing `["user", "project", "local"]`. With the option left out, `query()` reads what the Claude Code CLI reads from disk: user, project, and local settings, CLAUDE.md files, and the skills, agents, and commands under `.claude/`. To run without those, pass `settingSources: []` explicitly. Even then, inputs such as managed policy settings and the global `~/.claude.json` config are still read.